A mod, in the anthropics/claude-code GitHub repository, is a Claude Code plugin whose behaviour lives in a hooks module. That module has one entry point, `register(on, options)`, and it hooks the engine's events as functions with the shape `($, e, next)`. Claude Code ships with seven mods inside it: `sec-default`, `diff`, `telemetry`, `agents-md`, `privacy`, `hipaa-default` and `easel`. Their source code is the repository's `mods/` folder, published as it is built into the Claude Code binary.